Making AI adoption stick at a customer involves building integrations and internal capabilities, and the cloud consultancy Caylent assigns that job to teams placed within the customer's own organization. Such embedded teams are described as forward-deployed. They belong to Caylent's Anthropic Consulting and Engineering practice, known as ACE, which launched in April 2026.